**Q: In the text editor tool's `view_range`, I assumed lines count from 0 like a Python list, and that -1 drops the last line. My output looks off by one. What's the rule?**

Both assumptions are wrong. For the `view` command of the Claude API's text editor tool (`str_replace_based_edit_tool`), `view_range` is an optional array holding two integers: the line to start at and the line to end at. Numbering is 1-indexed, so the first line of a file is line 1. An end value of -1 means "keep reading until the file ends." This input requests everything from line 16 onward:

```json
{"command": "view", "path": "primes.py", "view_range": [16, -1]}
```

The parameter is relevant only to files. It has no role when `path` points to a directory that Claude wants listed.